**Pro subscriber here. Can I use the Claude Security plugin, or is it only for bigger accounts?**

You can use it on Pro, with one extra step. The Claude Security plugin orchestrates its scanning agents through Claude Code's dynamic workflows, and on the Pro plan you have to turn those on. Run `/config` in Claude Code and enable them from the Dynamic workflows row.

More generally, the plugin needs one of three kinds of access for those dynamic workflows: a paid plan, Anthropic API access, or a third-party provider such as Amazon Bedrock, Google Cloud's Agent Platform, or Microsoft Foundry.